A 400 error on an attempt to stop a thread in a Claude Managed Agents multiagent session (beta) is what the client gets when the named thread is already terminated. A thread that is merely idle, having stopped with `end_turn` or `budget_reached`, gives another outcome: the event is a no-op. Client code should keep terminated threads apart from idle ones when sending `user.interrupt` with a `session_thread_id`.